Olu looks after a monitoring script that can send an HTTP request when disk usage climbs. Today it writes to a log file, and he tells Claude Code to read that file when he remembers to.

A webhook-style Claude Code channel gets those events to Claude as they happen. A channel is an MCP server that pushes events into a Claude Code session. For webhooks such as CI or monitoring events, the channel server listens on a local HTTP port. The external system POSTs to that port, and the server pushes the payload on to Claude.

With a channel listening on port 8788, Olu's script can send:

```bash
curl -X POST localhost:8788 -d "disk usage at 91% on build host"
```

Channels are in research preview; Team and Enterprise organizations must explicitly enable them.